A misplaced cron field or the wrong timezone is easier to catch right after creation than after the first run. Claude Managed Agents (beta) helps by returning the next fire times, in UTC, with each newly created scheduled deployment. A weekly schedule of `"0 20 * * 5"` in `America/New_York` came back in one example as `["2026-05-09T00:00:00Z", "2026-05-16T00:00:00Z", "2026-05-23T00:00:00Z"]`, seven days apart as expected. The field to read is `schedule.upcoming_runs_at`. Its timestamps shouldn't serve as downstream deadlines, since jitter can delay an hourly deployment by up to 9 minutes.